**Q: I teach first grade, and I'm a little worried. Most of my kids can't read a paragraph yet, let alone an old letter. What would Claude's lesson-plan skill actually give me for a history lesson?**

For K–2 social studies, the `k12-lesson-plan-creation` skill from Anthropic's k12-teacher-skills repository avoids independent reading. Background knowledge is meant to arrive as a read-aloud or a class discussion. The materials children examine are photographs, illustrations, artifacts and oral histories, and the skill says to avoid dense text. Analysis questions are discussed orally first, before any writing happens. Vocabulary is capped at 4 words, and each one is defined with visuals or gestures.